An allow verdict in srt-proxy's decider protocol, version 1, can edit the headers of the request it approves. srt-proxy is the HTTP proxy of Anthropic's Sandbox Runtime, and the decider is the process that sends it verdicts:

```json
{"t":"verdict","id":7,"action":"allow",
 "setHeaders":{"x-tenant":["a"]},"removeHeaders":["x-api-key"]}
```

`setHeaders` is held to the same limits as a request, including 190 header values and 64 KiB of names and values. `removeHeaders` takes at most 190 names and 64 KiB. A reason may be up to 1 KiB. Sizes are UTF-8 bytes, and a verdict past any limit breaks the protocol.